**Q: My files pass through the MCP server itself. Can Claude reuse the user's token instead of me signing URLs?**

Yes, if the URL has the same scheme, host, and port as your connector's address. Under the experimental `io.modelcontextprotocol/files` extension, set `credentials` to `"include"` on the target, the object that says where Claude sends or gets one file. Claude then transfers the file with the `Authorization` header that it sent on the tool call.

Two safeguards are your job. Name a URL that your MCP server's own application serves, because another application on the same host would receive the user's token. Also check that the token belongs to the user you issued the target to. Claude refuses `include` targets for some connectors, and `"omit"` suits large files and multiple uploads better.